**Worked example: allowing `example.com` on one OpenShell sandbox, then removing it**

A Claude Managed Agents session in the NVIDIA OpenShell quickstart (anthropics/claude-quickstarts) has gone idle, and `on-work.sh` has stopped its sandbox. The shell variables `$session`, `$environment` and `$sandbox` hold the session ID, environment ID and sandbox name. The goal is to let `curl` reach `example.com` on this sandbox alone.

Add the rule, then send the session a message, which restarts the stopped sandbox:

```sh
openshell policy update "$sandbox" \
  --rule-name example \
  --binary /usr/bin/curl \
  --add-endpoint example.com:443:read-only:rest:enforce
ant beta:sessions:events send \
  --session-id "$session" \
  --event '{type: user.message, content: [{type: text, text: "I changed the policy to allow example.com. Run curl -sS -o /dev/null -w \"%{http_code}\" https://example.com and report the result."}]}'
```

The update prints `Policy version 2 submitted`, and `start.sh` prints `(restarting)`. Because the sandbox was stopped, the rule arrives at this start; a running sandbox would have received it within about ten seconds. The agent reports `200`, readable with `ant beta:sessions:events list --session-id "$session" --type agent.message --transform 'content.#.text' --format yaml`.

The rule survives stop and start, so the sandbox now allows a host that `policy.yaml` does not. A drift check shows this:

```sh
sed -e "s/SESSION_ID/$session/" -e "s/ENVIRONMENT_ID/$environment/" policy.yaml > boundary.yaml
openshell sandbox get "$sandbox" --policy-only > sandbox.yaml
openshell-prover check sandbox.yaml --boundary boundary.yaml
```

It prints `result: exceeds_boundary`, names `example.com:443` as the counterexample and exits 1. Now remove the rule, a step to take whether or not the check was run, and test again:

```sh
openshell policy update "$sandbox" --remove-rule example
openshell sandbox get "$sandbox" --policy-only > sandbox.yaml
openshell-prover check sandbox.yaml --boundary boundary.yaml
```

This time the output is `result: within_boundary` with exit 0.